Rashid's chat bridge handles several conversations at once. The code for sending answers works, but he hasn't yet told Claude to use it or how to pick the right conversation.

In a two-way Claude Code channel, an MCP server that pushes events into a session and lets Claude respond, that guidance lives in the `instructions` string of the `Server` constructor. Claude Code delivers it to Claude as context when the server connects. It should tell Claude to route replies through the reply tool and say which attribute of the inbound `<channel>` tag to pass back. In TypeScript:

```ts
instructions: 'Messages arrive as <channel source="webhook" chat_id="...">. Reply with the reply tool, passing the chat_id from the tag.'
```

The `chat_id` attribute comes from the `meta` param of the inbound notification. Channels are in research preview, and Team and Enterprise organizations must explicitly enable them.